# Decision Guide: Choosing a Command in the Product Management Plugin

Four of the slash commands in Anthropic's Product Management plugin concern direction, plans, competitors, and reporting. The situation determines which one fits.

**The question is still open.** Choose `/brainstorm` when there is a product idea, problem space, or strategic question to think through with a partner. Divergent ideation, assumption testing, and strategy exploration are all supported, with frameworks like How Might We, Jobs-to-be-Done, First Principles, and Opportunity Solution Trees.

**The question is about competitors.** Choose `/competitive-brief`, which researches competitors and produces a brief containing feature comparisons, positioning analysis, and strategic implications. The skill on that subject, `competitive-analysis`, covers feature comparison matrices, positioning analysis, and win/loss analysis.

**The plan needs to be made or changed.** Choose `/roadmap-update`, which handles a new roadmap, an update to an existing one, or a reprioritization. Three formats are supported, along with dependency mapping:

- Now/Next/Later
- quarterly themes
- OKR-aligned

**Other people need to hear the status.** Choose `/stakeholder-update`. It generates weekly, monthly, or launch updates, tailors them to executives, engineering, or customers, and pulls context from connected tools. The `stakeholder-comms` skill covers update templates by audience, risk communication, and decision documentation.

| Need | Command |
|---|---|
| Explore an idea or strategic question | `/brainstorm` |
| Analyze competitors | `/competitive-brief` |
| Create or reprioritize a roadmap | `/roadmap-update` |
| Report status to an audience | `/stakeholder-update` |